**Q: Has Anthropic written anything practical about getting a large, regulated company ready to modernize legacy code with AI agents?**

Yes. On September 23, 2026, Anthropic published "How to prepare for AI-driven code modernization projects," written by Jonah Ezekiel and Lexie Tonelli. The article belongs to Notes from the Field, a series in which Anthropic's forward deployed engineers share best practices inspired by real customer deployments. This installment draws on their experience managing large code modernization projects with Claude Code, and its subject is how to organize such projects for critical systems and regulated enterprises. It concentrates on the work that comes before the modernization: defining what done means, deciding what evidence a change must carry, settling how certified changes reach production, and staging what the run needs to start.